**Can Claude hand a file from a session to one of our managed MCP servers, and save files it gets back? We run a third-party deployment of Claude Desktop.**

Yes, once you turn it on. For third-party (3P) deployments, Claude Desktop v19.28495.1 (2026-12-15) added `mcpFileUploadsEnabled` and `mcpFileDownloadsEnabled`, both off by default. They let Claude send a session's files to the `http` servers listed in `managedMcpServers` and save the files that those servers return.

There are two limits to know. The transfers don't work in SSH or WSL sessions. And each key covers all the `http` servers in `managedMcpServers`, not just the one you have in mind, so make sure you trust every one of them before you turn on either key.